**Default configuration: no database, nothing survives a restart**

The default configuration of a self-hosted Claude Managed Agents server has no database set up. In that state, the server holds data such as agents, sessions, and session history in memory only, so restarting the server erases all of it. Once you set up a database, the server stores that data there. You run the database yourself, along with the server and the sandboxes.